**Worked calculation: choosing a token limit for a JSON response**

Suppose a request to `claude-opus-5-6` uses JSON outputs, the structured outputs mode of the Claude API that holds the response to a JSON schema. You estimate 500 tokens of JSON and 1,500 tokens of thinking.

The estimate to double is 2,000, because thinking tokens count toward the limit and thinking is on by default for many models. Twice that is about 4,000. The margin matters because output that never appears in the response can count too.

```python
import json
import anthropic

client = anthropic.Anthropic()

response = client.messages.create(
    model="claude-opus-5-6",
    max_tokens=4000,
    messages=[{"role": "user", "content": "Summarize: the release slipped one week."}],
    output_config={
        "format": {
            "type": "json_schema",
            "schema": {
                "type": "object",
                "properties": {"summary": {"type": "string"}},
                "required": ["summary"],
                "additionalProperties": False,
            },
        }
    },
)

if response.stop_reason == "end_turn":
    texts = [block.text for block in response.content if block.type == "text"]
    print(json.loads(texts[-1])["summary"])
else:
    print(f"No usable output: {response.stop_reason}")
```

This Python code parses only on `end_turn`, since any other stop reason means the JSON might not match the schema. An undersized limit shows up as `stop_reason: "max_tokens"`. That response may have ended before reaching the number you set, and its output may be short, empty or incomplete. Retry with a higher value. Java and PHP spell the parameter `maxTokens`; C# and Go spell it `MaxTokens`.

A stop sequence, text that ends generation when it appears, is a separate way for JSON to end early. It has that effect only where the schema allows the text, such as inside the `summary` string. At any other position, it counts as output that doesn't match.